**Recognizing a service account removal response**

A `type` value of `"service_account_workspace_member_deleted"` marks a Claude API object that reports a service account being removed from a workspace; that value is also the field's default. Two string fields accompany it, making three in total:

```
type: "service_account_workspace_member_deleted"
service_account_id: string
workspace_id: string
```

An object with this shape is a `ServiceAccountRemoveResponse`.